**Q: In the Windows .NET setup that the Zoom plugin describes, my C# project references `videosdk.dll` directly. Yes?**

It does not. The Zoom plugin's SDK wrappers guide lays out a dependency chain with three links, and a wrapper sits in the middle. The managed C# app references `ZoomVideoSDK.Wrapper.dll`, a C++/CLI mixed-mode assembly, meaning it holds both managed and native code. That wrapper loads the native `videosdk.dll` and its dependencies dynamically at runtime. The project reference therefore points at the wrapper, and the native Zoom library is loaded only once the program is running.

```
C# App (managed)
    ↓ references
ZoomVideoSDK.Wrapper.dll (C++/CLI mixed-mode)
    ↓ loads dynamically at runtime
videosdk.dll + dependencies (native)
```